# Reference briefing: List RBAC Role Permissions in the Claude API

The Claude API has an endpoint named List RBAC Role Permissions, which lists the permissions that an RBAC Role grants. RBAC is the usual abbreviation for role-based access control, in which permissions are attached to roles. This endpoint starts from one role and reports what that role grants.

The HTTP method and path are:

```
GET /v1/organizations/rbac_roles/{rbac_role_id}/permissions
```

The path has one variable part, `{rbac_role_id}`, which stands for the ID of the role being examined. Everything else is fixed text. The prefix `/v1/organizations/rbac_roles/` comes before the ID, and `/permissions` comes after it.

Anthropic documents the endpoint in the beta organization part of the Claude API reference, on a page titled "Permissions" at this address:

```
https://platform.claude.com/docs/en/api/beta/organization/rbac_roles/permissions
```

That page describes the operation in one sentence: "List the permissions an RBAC Role grants." It also names an object type, `BetaRBACRolePermission`, under the heading "Beta RBAC Role Permission". The word "beta" appears in the documentation address and at the start of the object's name, while the request path itself begins with `/v1/organizations` and does not contain it.